**Putting an upper bound on automated tool rounds**

A scheduled job that lets Claude call tools through the SDK tool runner (beta) might need a guarantee that the loop ends after a fixed count of iterations, even if Claude is still requesting tools. The setting for this is an iteration cap. Write it as `MaxIterations` in Go, as the method `.maxIterations()` in Java, and as `maxIterations` in PHP or C#; its base spelling is `max_iterations`. The cap is opt-in, so it takes effect only after you set it.